Before a self-hosted Claude Managed Agents server will take an environment variable credential (one where the sandbox holds a placeholder instead of the secret), an operator has to enable a component that is disabled by default. That component is a proxy standing between the sandboxes and the internet, and it comes in the release archive. It is called the egress gateway, and its program name is `cma-egress`.